Decoding a token from an event-ticketing backend, the developer finds two intended recipients: `"aud": ["seat-map", "claude-assistant"]`. The developer wonders whether a second, single-recipient token is needed for Claude API access.

It isn't. In a Workload Identity Federation (WIF) rule, which decides which JWTs can be exchanged for short-lived Anthropic tokens, the `audience` matcher requires the `aud` claim to contain one exact string. When `aud` is an array, any element that matches exactly satisfies the check:

```json
"match": {
  "subject_prefix": "svc:ticketing-backend",
  "audience": "claude-assistant"
}
```

The match is on the whole string, so `claude` or `claude-assistant-v2` would fail against this token. The `subject_prefix` line is there because Anthropic rejects a `match` block holding only `audience`. At least one of `subject_prefix`, `claims` or `condition` must accompany it.